CAISey, the research and information tool for CAIS platform users that is listed in the Claude marketplace, has four tools named on its listing page:

```
ask_caisey
get_caisey_session
list_caisey_sessions
render_citation_page
```

Three of the four identifiers contain the product's name, `caisey`, while `render_citation_page` does not. Two of them, `get_caisey_session` and `list_caisey_sessions`, refer to sessions.